Beta-shaped Skill objects that keep arriving from the Claude API, with `display_title` rather than `display_name`, can come from the SDK release in use. Consider a TypeScript project on a release older than 0.122.0 that cleared its list of beta names but left its calls in the beta namespace. That release still attaches `skills-2025-10-02` on its own, so the project has not migrated. It can move its calls to `client.skills`, or upgrade to 0.122.0 or later, where keeping `client.beta.skills` works because the header is no longer sent.